A calendar assistant written in Go lets Claude book meeting rooms. The developer described the required room name and start time in a schema, and her booking code uses whatever arrives without looking at it. She assumes that something upstream compares the values with that description.

The beta streaming tool runner in the Anthropic Go SDK makes no such comparison. This runner, created with `client.Beta.Messages.NewToolRunnerStreaming`, builds each message and runs its tool calls, but it does not validate tool input against the tool's schema, the description of expected input that `InputSchema()` returns.

She has set `EagerInputStreaming` on the booking tool, using a `BetaToolParam` in `params.Tools` of her `BetaMessageNewParams`. With that field set, the handler, the function that executes the tool, should check the input itself. She adds checks at the top of it to confirm that the room name and start time are present and valid before any room is reserved.